**Q: MCP: who speaks first, client or server?**

The client does, every time. In the 2026-07-28 revision of the Model Context Protocol (MCP) specification, each interaction begins on the client side. The roles divide this way:

- The client sends JSON-RPC requests and JSON-RPC notifications.
- The server answers each request with a JSON-RPC response, which is either a result or an error.
- Before that response, the server can optionally send notifications scoped to the same request.

The server's messages thus follow from a request that the client made. Change notifications work the same way, because the client first has to send a `subscriptions/listen` request to open the stream that delivers them.